The spend dashboard at an engineering consultancy lists user IDs but no email addresses. Priya, who manages single sign-on there, checks the proxy logs and finds that requests from the Claude apps gateway carry just one identity header.

That is how the gateway behaves when the token from the identity provider (IdP) carries no email. An upstream with `forward_user_identity: true`, the `gateway.yaml` setting that names each developer to a proxy you run, then receives only `x-claude-gateway-user-id`. The two email headers, `x-litellm-end-user-id` and `x-claude-gateway-user-email`, are omitted.

Priya should look at which claims her IdP's token contains. If the email sits in a different claim, she sets `oidc.email_claim` to that claim and restarts the gateway, which reads its configuration once at startup. Identity forwarding requires a gateway running Claude Code v2.1.233 or later.